**How do I get a plain string out of a Claude Messages API response in Python?**

One approach appears in the Claude Cookbook recipe "Using Haiku as a sub-agent." The response's `content` holds blocks, each with a `type`. The recipe keeps only the blocks whose `type` is `"text"` and joins their `text` values with an empty separator, which yields a single string. With `messages` holding your request, it looks like this:

```python
from anthropic import Anthropic

client = Anthropic()
response = client.messages.create(model="claude-opus-5-5", max_tokens=2048, messages=messages)
text = "".join(block.text for block in response.content if block.type == "text")
```

In the recipe, this expression turns the Claude Opus 5.5 reply into the prompt string given to the Claude Haiku 5.5 sub-agents, the calls that each read one earnings report.